**String or constant for the model?**

*Quick one: I know the ID is `claude-opus-5-6`. I copied `Model::ClaudeOpus5_6` from a Rust snippet. Is that spelling shared by Claude's PHP and Ruby SDKs?*

No, that spelling belongs to the Rust SDK. Each language has its own way to select `claude-opus-5-6` in a messages request. In the PHP SDK you can pass the ID as a string:

```php
model: 'claude-opus-5-6',
```

The Ruby SDK offers an uppercase constant under `Anthropic::Model`:

```ruby
model: Anthropic::Model::CLAUDE_OPUS_5_6,
```

In Rust, `Model` comes from `anthropic::types::messages`, and the value goes to the request builder:

```rust
.model(Model::ClaudeOpus5_6)
```

All three forms refer to the same model, which supports structured outputs, the feature that makes Claude's reply follow a JSON schema.